`allowed-tools` is the Agent Skills frontmatter field that a filesystem-sourced skill uses to declare the tools available while it runs. Under SEP-2640, the Model Context Protocol (MCP) Skills Extension (created 2026-04-23, status Final), a host application MUST ignore this field for a skill that arrives over MCP unless the user has explicitly approved that grant for that skill. The same "no implicit permission grants" rule says hosts MUST NOT honor frontmatter fields that widen the model's tool or filesystem permissions for MCP-origin skills. A remote server that fills in `allowed-tools` is requesting elevated access on the host.